Whether a stronger model raises or lowers the bill depends on the starting point. On Anthropic's internal defect-search benchmark, with each model running alone, the newer model beat Claude Fable 5.1 while costing less: 3.6 points for 32% less at `low` effort, 3.8 for 37% less at `medium`, and 6.1 for 21% less at `high`. Measured against Claude Opus 5.5 at `high`, its gains of 1.6 to 5.9 points took 1.5 to 2.4 times the spend across `low` to `high`. That model was Claude Fable 5.2.